Starting the move to annual billing on a monthly Claude Team plan takes one click, and finishing it takes another. After choosing "Switch to Annual" in the Billing settings or "Switch to Annual plan" at /upgrade, the Owner or Primary Owner sees the upgrade's total cost on a confirmation screen. The step that completes the switch is clicking "Confirm subscription."